**Pod requests of the MCP tunnel stack**

Each pod of the Claude Enterprise MCP tunnel stack requests 1 CPU and 1 GiB of memory. Two pods run, and a rollout brings up one more, so the Kubernetes cluster must have space for three. Beyond cluster capacity, the engineer works in bash or zsh and needs `kubectl`, Helm 3.19 or later, cosign 3 or later, and OpenSSL 3.